Claude Code was the dominant AI coding tool among Datadog's engineers when claude.com published Michael Segner's article on the company on July 21, 2026. According to that article, every one of Datadog's engineers used AI coding tools for production code, and Claude Code drove at least two-thirds of that use.